**A user attaches a document to a prompt. Does my Inference hooks server get the actual file or only its text?**

That depends on the frame, meaning the payload sent to your Claude Enterprise organization's AI security server for a hook event.

In prompt and tool call frames, your server can see text extracted from attachments, along with message text, tool calls and their results. Those frames never hold raw file bytes, raw image bytes or system prompts.

A file frame belongs to file checks, which are in beta and cover only some uploads on claude.ai. It holds the file's metadata and sensitivity labels. The whole file is included only if an Owner turns on **Send file content**.